Priya runs a legal research assistant built on the Claude Agent SDK. One deployment serves several hundred lawyers, and she exports OpenTelemetry data to her team's collector. When she groups events by identity to see who uses the assistant most, every event appears to come from the same caller.

Nothing is broken. The Agent SDK runs the Claude Code CLI as a child process, and the CLI attaches identity attributes to every event based on the credential it uses to call Anthropic. In an application that serves many end users from one deployment, those attributes identify the service's credential. They do not identify the lawyer on whose behalf the agent acted.

To tell her users apart, Priya has to supply their identity herself. She sets `OTEL_RESOURCE_ATTRIBUTES` on each `query()` call, with percent-encoded values for attributes such as `enduser.id` and `tenant.id`.